Consider a pipeline that splits its material into pieces because 200K tokens of context is too little, and shortens replies to stay under 64K tokens on the synchronous Messages API. Those are the ceilings of the legacy Claude Haiku 4.5, whose reliable knowledge cutoff is Feb 2025. The same pipeline gets 1M tokens of context, 128K tokens of max output and a Jun 2026 reliable knowledge cutoff by switching to the current Haiku model, Claude Haiku 5.5.